**I'm building my first tool-using agent on Claude Opus 4.6. An older tutorial adds a beta so the model can reflect after each tool result. Do I copy that part?**

Skip it if you use adaptive thinking. Thinking between tool calls is called interleaved thinking. The tutorial most likely targets extended thinking, the `budget_tokens` mode, which offers interleaving only with a beta and only on certain models. That beta is `interleaved-thinking-2025-05-14`.

Adaptive thinking (`thinking.type` set to `"adaptive"`) includes interleaved thinking, so thinking between tool calls is always possible with no beta. If you've already pasted the tutorial's code, delete `interleaved-thinking-2025-05-14` from your betas when you switch the Claude API request to adaptive. Extended thinking is deprecated on Claude Opus 4.6, so adaptive is the mode to build on.